Before bringing his company's own encryption key to Claude Platform, the developer of a real estate listing assistant expects that any feature the key can't cover will simply vanish. Afterward he sees that audit logs and user profiles still work, and he wonders whose key protects their data.

Customer-managed encryption keys (CMEK) don't cover everything. Some data on Claude Platform stays encrypted with Anthropic's key, and the features that store it remain available. Audit logs and user profile fields are two such cases, so a working feature isn't proof that the customer's key covers its data. Some of these features can be turned off in **Settings**, which is where he should look for ones he doesn't want. Not all can: no setting turns off Claude Console feedback.